Emeka's museum kiosk already shows a Zoom activation code, but he cannot see how the kiosk learns that a staff member approved it on her phone. In Zoom's Device Authorization Flow, as laid out in the Zoom plugin's OAuth guide, the device finds out by polling, which means asking repeatedly. Every `interval` seconds it sends `POST /oauth/token` with the device grant type and its `device_code`, and it repeats until success or timeout. Both `interval` and `device_code` come from the earlier `POST /oauth/devicecode` response.

The guide's polling request goes to `https://zoom.us/oauth/token` with this body:

```javascript
qs.stringify({
  grant_type: 'urn:ietf:params:oauth:grant-type:device_code',
  device_code: device_code
})
```

Because `interval` is in seconds, the example converts it for JavaScript timers:

```javascript
const pollInterval = interval * 1000; // Convert to milliseconds
```

Success arrives as a response containing `access_token` and `refresh_token`.